**Q: What do I need to have on hand for the Linear connect form in Claude Tag? Do I have to look up a hostname?**

You don't need to look one up. The Claude Tag connect form for Linear has two fields. Claude's API key takes the API key you created in Linear, which starts with `lin_api_`. Allowed websites comes preset to `api.linear.app`. So the one thing to bring is the key, ideally made from a dedicated Linear seat for Claude and scoped to particular Linear teams. The form may also offer to include the Linear plugin; if it does, keep that box selected before you click Connect.